To save a manual step, a developer at a music-lesson booking app wants his setup script to read the organization ID out of an Activity Feed response and feed it to the tool that checks those same events.

He should copy the UUID from the Claude Console instead. `axt-verify`, Anthropic's verifier for the beta Access Transparency transparency log, builds the expected origin from the UUID given with `--org`. The origin is the log's fixed name, `axt.anthropic.com/<your organization UUID>`, and it appears as the first line of each signed checkpoint. Any checkpoint whose origin line differs is rejected.

Compliance API responses are the thing being verified, so they stay untrusted until they check out against values he holds himself.

```bash
axt-verify --org 25f6429a-3293-49bf-afed-cb312911554b \
  --state /var/lib/axt-verify/25f6429a-3293-49bf-afed-cb312911554b.state \
  run
```

Here the UUID is an example; his own comes from the Console.